A platform lead at a media company has already built an Amazon Bedrock guardrail, and her team's Claude traffic reaches Bedrock through the Claude apps gateway. She would like every request that goes out that way to pass under the same guardrail. The gateway config lists several Bedrock upstreams, and her first idea is to try it on just one.

Claude Code 2.1.281 added a `guardrail` option on the gateway's Bedrock upstreams for this purpose. It takes the guardrail's id and version:

```
guardrail: {id, version}
```

Once set, the guardrail is applied to every request sent through those upstreams. Her one-upstream trial won't fit the rule that comes with it, though: the option must be set on all Bedrock upstreams or on none of them. She therefore adds it to each Bedrock upstream together.